A developer whose login system is hosted by a vendor can still let people sign up with their Claude account from an MCP connector, provided that the developer can change the authorization endpoint, the login page and the permission screen. A test server and a domain that the developer owns are among the other items needed to build and publish. Being able to edit those three parts is what the signing in with Claude beta means by control of your authorization server.